**I've bought basketball and baseball seats for years, but lately I go to more stand-up shows and festivals, sometimes abroad. Am I right that StubHub in Claude goes beyond sports and beyond one country?**

Yes. StubHub's listing on the Claude marketplace names concerts, sports, theater, comedy and festivals among the events you can discover, and it ends that list with "and more". Comedy and festivals are therefore both named explicitly. On reach, the listing says StubHub has over 50 million listings across 200+ countries, all discoverable in one place. Those figures are the ones the marketplace listing gives.